**Worked example: weighing three residences by location with M2Immo**

Consider a buyer who wants a new-build home in France and cares about the daily commute and the school run. M2Immo, a plugin listed in the Claude marketplace, is built for searching and comparing new-build homes and land in France from M2's partner developers. The example below is hypothetical and follows the capabilities that the plugin's listing names.

The buyer begins by filtering the offers, one of the four actions that M2Immo advertises along with comparing, checking availability and requesting a callback. Suppose three residences remain after filtering.

Location is now the open question, and the plugin has a skill for it called comparer-programmes-et-lieux. Its French description is: "Comparer plusieurs résidences neuves du catalogue M2Immoneuf et les situer sur une carte, avec distances à des lieux de référence (travail, gare, école) et plans PDF." The skill compares several new-build residences from the M2Immoneuf catalogue and places them on a map. A reference place is a location that distances are measured to, and the description lists work, a train station and a school. The buyer in this example could ask how far each of the three residences lies from the office, the station and the children's school, and then look at the PDF plans that the skill also supplies.

With one residence preferred, two of the plugin's listed actions remain. The buyer checks whether the home is available and then requests a callback.